Which identifier ties an answer to the question? A developer on a library catalog assistant has the session ID, the tool's name and a request number generated by her own server, and she is unsure which one tells the agent that "3 copies available" belongs to its lookup.

None of those three is the right one. In Claude Managed Agents (beta), a request to run a custom tool, meaning a tool that the application executes, arrives as an `agent.custom_tool_use` event with its own ID, such as `sevt_abc123`. In the Anthropic Go SDK, that event ID goes into the `CustomToolUseID` field of the result. She answers only after checking the event's `evaluated_permission`, confirming an `ask` before running the tool and leaving a `deny` unrun and unanswered.

```go
result := &anthropic.BetaManagedAgentsUserCustomToolResultEventParams{
    CustomToolUseID: "sevt_abc123", // ID of the agent.custom_tool_use event
    Content: []anthropic.BetaManagedAgentsUserCustomToolResultEventParamsContentUnion{{
        OfText: &anthropic.BetaManagedAgentsTextBlockParam{Text: "3 copies available."},
    }},
}
```